A self-hosted runner session left waiting at a nested subagent's permission prompt became eligible for release on December 16, 2026. Uncommitted changes in such a session should be preserved with a `post-session` hook. The Claude Code 2.1.349 release brought this about by widening what the runner's `--release-idle-session-min` option releases.